# Worked example: a Zoom Video SDK Linux listener for audio, chat and commands

Suppose a C++ application on Linux wants raw audio, chat events and command channel messages from a Zoom Video SDK session. The API reference in the partner-built Zoom plugin (`anthropics/knowledge-work-plugins`) places all of these callbacks on `IZoomVideoSDKDelegate`. Each method there is a pure virtual `void` function, so the class below is only an excerpt: a complete class also overrides the remaining methods.

```cpp
class Listener : public IZoomVideoSDKDelegate {
public:
    // Raw audio
    void onMixedAudioRawDataReceived(AudioRawData* data_) override {}
    void onOneWayAudioRawDataReceived(AudioRawData* data_,
                                      IZoomVideoSDKUser* pUser) override {}
    void onSharedAudioRawDataReceived(AudioRawData* data_) override {}

    // Chat
    void onChatNewMessageNotify(IZoomVideoSDKChatHelper* pChatHelper,
                                IZoomVideoSDKChatMessage* messageItem) override {}
    void onChatMsgDeleteNotification(IZoomVideoSDKChatHelper* pChatHelper,
                                     const zchar_t* msgID,
                                     ZoomVideoSDKChatMessageDeleteType deleteBy) override {}
    void onChatPrivilegeChanged(IZoomVideoSDKChatHelper* pChatHelper,
                                ZoomVideoSDKChatPrivilegeType privilege) override {}

    // Commands
    void onCommandReceived(IZoomVideoSDKUser* sender, const zchar_t* strCmd) override {}
    void onCommandChannelConnectResult(bool isSuccess) override {}

    // ...the remaining IZoomVideoSDKDelegate methods
};
```

Of the three raw audio methods, the one-way version alone receives an `IZoomVideoSDKUser*` next to the `AudioRawData*`. The mixed and shared versions receive audio data only.

All three chat methods begin with an `IZoomVideoSDKChatHelper*`, the chat messaging helper. After it comes a message object for a new message, a message ID and delete type for a deletion, or a privilege type for a privilege change.

The two command channel methods take no helper. `onCommandReceived` gives the sender and the command string, and `onCommandChannelConnectResult` gives a single `bool`.

To register the listener, pass a pointer to it to `addListener(IZoomVideoSDKDelegate* listener)` on the `IZoomVideoSDK` object, the SDK's main singleton. `removeListener`, which takes the same parameter type, removes it.